**Writing tasks, code blocks and collapsible panels into Confluence pages**

A to-do item in Confluence's XHTML storage format is an `<ac:task>` holding `<ac:task-status>` and `<ac:task-body>`, inside `<ac:task-list>`:

```xml
<ac:task-list><ac:task><ac:task-status>incomplete</ac:task-status><ac:task-body>Do the thing</ac:task-body></ac:task></ac:task-list>
```

A code block needs the `code` macro, with a `language` parameter and CDATA in `<ac:plain-text-body>`. Collapsible text uses `expand`, with a `title` `<ac:parameter>` and an `<ac:rich-text-body>`, the element that `info` panels also use. A table of contents is just `<ac:structured-macro ac:name="toc"/>`. The confluence plugin's API reference in Anthropic's claude-tag-plugins repository writes all four macros as `<ac:structured-macro ac:name="...">`.